**Am I right that the oncall-kit runner example doesn't page anyone for a cloud provider stockout?**

You are. Under the escalation rules in the fictional runner-infra triage reference from Anthropic's oncall-kit, a provider stockout, where the cloud provider has run out of a machine type, gets a business-hours ping plus status communication. The stated reason is that "paging won't make machines exist." Two situations are page-severity per `ONCALL.md`: all runner classes being down, or queue age blocking every merge. These rules are example content from the kit's made-up webshop-CI universe, and a team's own version is drafted from its incident history.